**How the Tally plugin works, according to its listing**

The Tally plugin, as its Claude marketplace listing describes it, takes a plain-English description as its starting point. The user says what form they need, and the app generates questions that the listing calls "clear, well-structured" and usable right away. The same listing claims that this takes a user "from idea to ready-to-build form in seconds" while keeping the workflow simple and efficient.